The task primitive, as proposed for the Model Context Protocol (MCP) in SEP-1686 (created 2025-10-20), is designed to augment other requests. Tool calls are one example of a request it can augment. Its purpose is to enable "call-now, fetch-later" execution patterns across all requests, on the condition that the server supports the primitive. SEP-1686 is the historical record of the experimental tasks feature in the `2025-11-25` specification.